Priya runs the checkout for an online shop, and customers who double-click the pay button are being charged twice. She wants to hand the fix off, but she needs to control what the helper is allowed to do and to check the result before accepting it.

Claude Code, Anthropic's coding product, takes this kind of handoff. A user can give it a bug fix, a test or a multi-day migration, and the user sets its permissions. Priya describes the bug in plain words, for example: "We're seeing duplicate charges when customers double-click the pay button. Can you find and fix it?" She can then steer and review the work from any of five places: her desktop, her terminal, her IDE (the editor environment where she writes code), Slack or the web.